Require SSO for Claude and Require SSO for Console are two settings in the parent organization console at admin.claude.com that force single sign-on for a domain's users. They belong to Claude centralized management, in beta on Enterprise plans. Both apply per domain. A parent owner or admin can change them under Domains inside an identity provider's configuration on the Identity providers page, or directly on the Domains page.